Across one legal services firm, employees have been trying AI on their own, each in a different way and with no shared structure. The head of technology wants to know how another company turned that sort of patchwork into something organized.

ABC Legal faced a comparable starting point. According to the Claude Resources page, ABC Legal used Claude Managed Agents to transform its organization's AI adoption from scattered experiments to a governed fleet of specialized agents. The description names two changes: the agents are governed as a fleet, and each is specialized. The story's title, "How ABC Legal turned every employee into a builder with Claude Managed Agents," points to who does the building, which is employees throughout the organization. It is listed under Law.